An LLM gateway, or a proxy on the way to it, can answer Claude Code with content that isn't from the Claude API, often a login page or an HTML error page, while still returning HTTP status 200. A curl request to the gateway is the way to test this, and the remedy is repairing the gateway route that serves the non-API content. Claude Code describes this situation with the message `API returned an empty or malformed response (HTTP 200)`.